A sporting-goods wholesaler sends a welcome note to employees who sign up for Anthropic's Claude training, and right now people have to announce their sign-up in a chat thread. The developer wonders whether a script could learn who enrolled and how to reach them.

The Admin API exposes Claude Academy enrollments, and an Enterprise Admin API key reads them with the `read:academy` scope. What the key reads includes members' email addresses, so the script can address the note directly or match each enrollment to a row in the wholesaler's staff list.

Anyone holding the key can read those addresses too, which is worth mentioning when requesting it. The request goes to the primary owner, who can select any scope; an organization owner can select only Compliance API scopes and cannot grant `read:academy`.